The MCP connector's off state, which an organization admin sets in the Claude Console, makes three Claude Managed Agents (beta) operations fail. Creating a session fails if its agent has Model Context Protocol (MCP) servers. Updating a session to add an MCP server fails. Validating an MCP OAuth credential in a vault, a registered collection of credentials, fails too. Existing sessions continue without their MCP tools. The setting is not available on Amazon Bedrock.